**Connection dropped while the reply was half rendered**

*New to Claude Managed Agents. My network blipped while I was showing a live preview of the agent's answer, and now the UI is stuck on a partial sentence. Is the rest lost?*

The preview chunks you missed are gone, but the answer is recoverable. Those chunks are event deltas (a beta feature), and they are not replayed. To reconnect, reopen the stream, then list the event history, which for a session is `GET /v1/sessions/{session_id}/events`. That history holds any buffered events emitted during the time you were disconnected. If the model request finished in that gap, it includes the complete `agent.message` that your preview was waiting for. Use its content to replace the partial text on screen.